An application has to be able to send certain web fetch results back to the Claude API in its following request. For that reason, results of fetches that Claude called directly always appear whole, as do those from a code execution call that paused before finishing. Only results consumed by a completed code execution call in the same response can be dropped, which marks the boundary of `"response_inclusion": "excluded"` on `web_fetch_20260318` and later.